A graduate preparing for the Virginia bar asks for ten Civil Procedure questions and is met with a few questions of Claude's own before any practice begins. He wonders why.

The first step of a session in the `bar-prep-questions` skill, part of the law-student plugin in Anthropic's claude-for-legal repository, is confirmation. Claude confirms the subject, the number of questions, and whether the format is MBE (Multistate Bar Examination multiple choice), essay or mixed.

One more question applies when two conditions both hold: the student's jurisdiction has a state-specific component, and the subject is one where rules diverge (Evidence, Professional Responsibility, Civil Procedure or Criminal). Then Claude asks whether to run the UBE/majority rule, the state-specific rule, or a mix. Virginia keeps a state-specific component and Civil Procedure is on that list, so he is asked. The skill holds that rules correct on one exam can be wrong on another.